**`MCP_SANDBOX_FULL_ADDRESS` and `MCP_APP_ORIGIN_FULL_ADDRESS`**

`MCP_SANDBOX_FULL_ADDRESS` gives the MCP Inspector the public `https://` address at which the browser reaches the Apps sandbox, the listener that frames MCP Apps (tools that carry UI). `MCP_APP_ORIGIN_FULL_ADDRESS` does the same for the app origin, which serves documents for apps whose UI resource declares `_meta.ui.domain`. Set them when the Inspector runs behind a TLS reverse proxy. Neither address may share an origin with the Inspector UI. A value that does share one is ignored, and a warning is given.